All the developer of a theater box-office tool wanted was a list of agent IDs without quotation marks. Two options with nearly the same name turned up in the help text, and it was unclear whether they were synonyms.

They are separate options of the `ant` CLI. `--raw-output` behaves like `jq -r`: it strips the JSON quotes from string results, which is what this job needs.

```bash
ant beta:agents list --transform id --raw-output
```

`--format raw` changes what is printed. It outputs the raw JSON bytes of the response body and does not auto-paginate, although list endpoints otherwise do. It also changes the target of `--transform`, the flag that filters a response with a GJSON path. Normally the path runs against each item of a list. With `--format raw` on a list endpoint, it runs against the pagination envelope that wraps the items. Agents are a beta resource, hence the `beta:` prefix.